# Plugin discovery and plugin visibility in Claude Code

An organization that distributes Claude Code plugins has two related concerns: how developers find the right plugin, and how administrators learn what was installed and used.

Discovery starts with the owner of a marketplace, the catalog that plugins are installed from. The owner can attach `relevance` signals to its entries, and Claude Code then suggests a plugin when a project matches. Three conditions must all hold before a marketplace's suggestions appear. The marketplace is registered on the user's machine. Its name is listed in `pluginSuggestionMarketplaces` in managed settings. Its source is declared in that same policy, either as its `extraKnownMarketplaces` entry or as an allowlist entry. For the official marketplace, listing the name is enough.

That key doesn't govern every surface. In the conversation of a cloud session, and in the Code tab of the desktop app, Claude can suggest plugins with or without `pluginSuggestionMarketplaces`, and those suggestions are turned off separately.

Visibility comes from two places. The first is OpenTelemetry: `claude_code.plugin_installed` records installs such as those from the `/plugin` command, while `claude_code.plugin_loaded` records each enabled plugin when a session starts. Unless `OTEL_LOG_TOOL_DETAILS=1` is set, both events redact or omit the names of third-party plugins and marketplaces.

The second is the Analytics API, on the Enterprise plan. `GET /v1/organizations/analytics/plugins` returns install and invocation counts for each plugin and each day, across Claude Code and Cowork, and the counts can be grouped by user or by RBAC group. Activity that reaches Anthropic with no plugin name is collected in a single aggregate `third-party` row.